Priya runs the backend for a small tutoring company whose services are all written in TypeScript. She needs to connect those services to Zoom and wants a framework that runs on the server and fits the language her team already uses.

The Zoom Rivet SDK, usually called Rivet, matches both requirements. The rivet-sdk skill of the partner-built Zoom plugin for Claude, kept in Anthropic's knowledge-work-plugins GitHub repository, describes it this way: "Rivet is a server-side framework for Zoom integrations in JavaScript/TypeScript."

To learn it, Priya starts at `SKILL.md` in `partner-built/zoom-plugin/skills/rivet-sdk/`, the entry point for full documentation and navigation. The skill's overview also links to `concepts/architecture-and-lifecycle.md`, `examples/getting-started-pattern.md`, `examples/multi-client-pattern.md` and `troubleshooting/common-issues.md`.